**A shell command that must reach the user verbatim**

If Claude Opus 5.5 needs to display a precise command midway through a tool-using turn, it should have a message-sending tool for that purpose. The `thinking` blocks it writes before tool calls are unsuitable, since the client gets only a summarized version of each note, typically one or two sentences with no dependable length. Claude recovers the note in full when the block is sent back. These blocks are progress updates, in beta on the Claude API.